**Usage by product counts and the Tool calls (30d) total**

The Usage by product table for a published connector in the Claude directory developer portal does not sum to the Tool calls (30d) card, which counts the `tools/call` requests Anthropic received for the remote MCP server in the last 30 days. Four things cause the gap. The table covers a shorter 7-day window, it drops low-volume rows (products with fewer than 50 calls), it shows only a fixed set of Claude surfaces, and it excludes Anthropic's internal monitoring traffic. Both figures are beta metrics that are computed daily.